Three edits turn a deployment's connection string into the one used for loading a self-hosted Claude Managed Agents backup on Kubernetes. Change the database to `<database>_restored`. Remove the password, since you'll be prompted for it. Make any certificate path refer to a copy on the local machine. The edited string is passed with `-d` to a `pg_restore` whose major version matches the database server's, fed by the `age`-decrypted backup:

```bash
age -d -i cma-backup.agekey cma_server-<old-version>.dump.age \
 | PGSSLMODE=require pg_restore -d '<connection-string-for-restored-database>' --no-owner --exit-on-error
```